**Models that keep only the turn in progress**

Claude Haiku 4.5 belongs to a small group of Claude API models whose default is to hold thinking blocks (Claude's reasoning before it answers) for the turn in progress only. Claude Sonnet 4.5, Claude Opus 4.1, Claude Opus 4 and Claude Sonnet 4 share that default on platforms that still serve them. With any of these five, sending a user message that isn't a tool result drops every earlier thinking block from the context. Developers don't need to delete the blocks themselves. Thinking block clearing changes the default in either direction.